**My onboarding script got a 400 while adding a teammate to a Workspace, and my JSON looks fine. Is a 400 always a malformed body?**

Not on this call. The Claude API's beta Create Workspace Member endpoint (`POST /v1/organizations/workspaces/{workspace_id}/members`) has its own error code, `workspace_member_limit_exceeded`, which comes back with HTTP status 400. To see whether that is what you hit, read the response body and check the value of `error.details.error_code`.

If the value is `workspace_member_limit_exceeded`, you have this endpoint's specific 400 error, and your script can handle it as its own case. If it isn't there, remember that the endpoint can also return the general HTTP errors that apply to any Claude API method.